A wedding caterer's chatbot fires the same twelve questions at every couple, even asking about bar service after they said the event is alcohol-free. Staff then retype the answers into the pricing system by hand.

The quote step in Anthropic's customer support agent guide shows a better design with Claude. In that car insurance example, the step begins when the customer expresses interest in a quote. Claude asks a set of questions to determine the appropriate quote and adapts those questions to the customer's responses. Claude then sends a request to use the quote generation API tool, along with the necessary information collected from the user. This relies on tool use, in which Claude requests a tool and receives its result.

The caterer's developer can expose the pricing system as such a tool and plan for Claude to gather the event details conversationally before requesting it.